**Deciding when to stop sending to a failing endpoint**

A brief endpoint outage should not halt a healthy webhook subscription, and a handful of failures should not halt a quiet one. A fixed failure count handles both cases badly, so MCP servers are advised to look at a sustained rate over enough data, for instance more than 95% failed deliveries in a rolling 60 minutes, counted across at least 100 attempts. Each server sets its own threshold, and pausing is optional. The MCP Events Extension (SEP-3415, created 2026-10-05) calls the pause suspension and reports it as `active: false` in `deliveryStatus`.